"Everything said and published by public companies, structured for AI and delivered in real time" is how one listing in the Claude marketplace on claude.com states its offer. The company making that claim aims the product at institutional finance and describes it as the first-party data layer for that field. The listing belongs to Quartr, a plugin for company research.